**Q: I assumed `items.source` has a different shape from `items.scope` in the `anthropic_beta_effective_spend_limits` Terraform data source, since they're separate blocks. Do I need to learn two layouts?**

No, one layout covers both. In this data source from the Anthropic Terraform provider, the nested schemas under `items.scope` and `items.source` mirror each other. Whatever read-only attribute a variant has in one block, it has in the other, and a variant with no attributes in one has none in the other.

For example, the `user` variant holds `user_id` under both `items.scope.user` and `items.source.user`, and `rbac_group` holds `rbac_group_id` in both places. The `organization` and `usage_tier` variants list no nested attributes in either block. The match concerns the schema: variant names and attribute names are the same on both sides.